**Running MCP tunnel setup with a new token**

"Run setup with a new token" is the Claude Enterprise MCP tunnel repair for cases where setup needs a token and has none that is valid. One case where setup needs a token is adding its certificate authority (CA) to the tunnel. In that situation, this repair takes the place of simply running setup again. An Owner creates the setup token for the tunnel under **Setup tokens**.